A half-finished decoding script sits in the repository of a coffee roaster's bag-label writer; its author only wanted to read four fields from the service's identity token. The service calls the Claude API through Workload Identity Federation, and spiffe-helper keeps its JWT-SVID, the short-lived token from Idira Secure Workload Access, in the file named by `ANTHROPIC_IDENTITY_TOKEN_FILE`.

A single `jq` command replaces the script. Run it where the workload runs:

```bash
jq -rR 'split(".")[1] | gsub("-";"+") | gsub("_";"/") | @base64d | fromjson
 | {iss, sub, aud, lifetime: (.exp - .iat)}' "$ANTHROPIC_IDENTITY_TOKEN_FILE"
```

It selects the payload segment, swaps the base64url characters for base64 ones, decodes and parses the JSON, and prints `iss`, `sub`, `aud` and the lifetime. It also keeps this live credential out of web-based decoders, where it must not be pasted.